Novelists use Beatriz's brainstorming app for long sessions with Claude, and she notices that late turns consume far more input tokens than early ones. Her app calls no tools, so she had assumed that bloated history was only an agent problem.

The conversation itself causes the growth. A user asks a question, Claude responds in detail, the user asks for elaboration, and this repeats dozens or hundreds of times. As the Claude Cookbook of November 24, 2025 notes, without compaction, by turn 50 every API call sends all 50 exchanges.

Context compaction, which replaces the history with a summary, is valuable here too. The `compaction_control` parameter of the Anthropic Python SDK works with `tool_runner` for workflows with tools, so Beatriz implements compaction manually in her chat loop, requesting a summary when tokens pass a threshold. For Opus 4.6, server-side compaction is recommended and handles context management automatically.